Diego leads a team benchmarking a document-summary service, and he wants every test run to use the US geography so that runs are comparable. So far he has relied on a wiki note asking developers to remember, and some forget.

A Workspace setting replaces the note. In the Claude API's Create Workspace endpoint (`POST /v1/organizations/workspaces`, beta organization API), `data_residency.allowed_inference_geos` sets the permitted inference geos. It takes either the string `"unrestricted"`, which is the default and allows all geos, or a list drawn from `"global"` and `"us"`.

```json
{
  "name": "Benchmarks",
  "data_residency": {
    "allowed_inference_geos": ["us"],
    "default_inference_geo": "us"
  }
}
```

Diego also sets `default_inference_geo` to `"us"`, because with a list the default must be one of its members, and it would otherwise be `"global"`.